**Link or invitation? Choosing how to share a Claude artifact**

**Whoever holds the link may open it.** Choose "Anyone with the link" under **Who has access** in the artifact's Share menu. On Pro, Max, and Ultra plans it is one of two choices, the other being "Only you." On Team and Enterprise plans it is available only if External sharing is on or an Owner has allowed that artifact individually. Ask an Owner or Primary Owner when it appears grayed out.

**Everyone at your organization should see it.** Team and Enterprise plans offer "Anyone at [your organization's name]." They also offer "Only people invited," and the menu reads "Only you" until someone is added.

**One named person should see it.** Send an email invitation, in beta on Pro, Max, Ultra, Team, and Enterprise. It works only for that person, who signs in to Claude with the invited address. This is how Pro, Max, and Ultra users give specific people access.

**Next, pick the access level.**

- Viewer opens the artifact, reads its comments, and can export most shared docs as Word, PDF, Markdown, HTML, or plain text. People invited from outside your organization can export too.
- Commenter adds commenting and downloading any files the artifact offers.
- Editor adds making changes.

**If you want comments from invited people, don't combine the methods.** Invited Commenters and Editors can't comment on an artifact that is also shared with "Anyone with the link," and they can't comment on a sheet. Where they can comment, they can't mention people and get no email notifications about comments. Asking Claude in a comment is closed to them, except for Editors in a doc.